Before recommending that his small agency spend time on exams, a training manager asks how many people have actually earned this credential, and how many have only taken courses. Anthropic's July 23, 2026 announcement about the Claude Certification Program gives both numbers. It reported that more than 36,000 consultants across more than 1,300 organizations had received Claude certification since the March launch. Separately, it reported that more than 400,000 people had completed Claude training that year through Anthropic Partner Academy, its free training platform for partners. The two figures measure different things: the larger one counts completed training, while the smaller one counts people who were certified, which requires passing a supervised, identity-verified exam.